**Q: I've been treating Claude API throttling as a simple count of calls. My service sends few requests, though each has a huge prompt. Am I safe from rate limits?**

A low call count alone doesn't make you safe. Claude API rate limits cover two measures: requests per minute (RPM) and tokens per minute (TPM). A workload with a handful of very large prompts needs to be checked against the token cap as well as the request cap. Both maximums are set by usage tier, the level your organization is assigned automatically. To measure a prompt ahead of time, the Token Counting API (`POST /v1/messages/count_tokens`) counts the tokens in a message before you send it, which helps with managing rate limits and costs.